The HubSpot Sales plugin for Claude sends its work back to HubSpot, according to its marketplace listing, which closes with the sentence "Everything writes back to HubSpot." That statement follows the list of what the plugin's skills do: importing contacts and deals, giving a prioritised morning brief, preparing for calls, drafting follow-ups, logging calls, updating records and reviewing the pipeline.